Diego, a solo developer, protects his reporting service with API keys, and people who connect a Model Context Protocol (MCP) client to it keep asking where the key goes. He is about to publish the server to the MCP Registry and wants clients told up front.

The Registry, currently in preview, lists remote servers through the `remotes` property of `server.json`, and an entry there can carry `headers` that MCP clients are instructed to send. An entry for an API key header can be written as follows:

```json
{
  "type": "streamable-http",
  "url": "https://analytics.example.com/mcp",
  "headers": [
    {
      "name": "X-API-Key",
      "description": "API key for authentication",
      "isRequired": true,
      "isSecret": true
    }
  ]
}
```

Here `type` selects the Streamable HTTP transport, `url` gives the endpoint, and the header object names `X-API-Key`. Diego substitutes his own URL, and his server must be publicly accessible at that address.